To confirm that an organization's managed agents setting changed, list activities through the Claude Compliance API at `GET /v1/compliance/activities` and inspect the `updates` of each `ClaudeOrganizationSettingsUpdated` activity. The old state is in `previous_value` and the new state is in `current_value`; either can be true, false, null or omitted. The entry to look for has `"managed_agents_enabled"` in its `type` field, and the schema calls that object `ManagedAgentsEnabled`.